An empty list of failed checks is itself a clue. When you save an Enterprise Frontier Safeguards (beta) workspace in the Claude Console with an Amazon S3 bucket chosen for Transcripts and Safety Cases, the save may fail with no checks shown and no reference to Human Review. Repeated attempts are pointless if the bucket's roles carry fixed names like `anthropic-efs-ingest`, since such a bucket can't take those files. This pattern counts as a refusal under the **Safety Case and Transcript storage** setting.